**Changing how Claude Desktop is managed while keeping the inference provider**

An administrator who wants to stop configuring Claude Desktop through MDM, a bootstrap server, or the app's own configuration window, yet keep the same inference provider, can migrate the fleet to the Enterprise Admin Console. Keeping the provider works unless it is the Claude API. Preparation starts with requesting an organization and connecting the identity provider, and the first run of the migration steps belongs on a test device.